Shoppers using a grocery app's chat helper stare at a spinner before any text appears, and some close the window. The developer needs replies to arrive sooner.

Claude Platform offers several ways to reduce latency:

- **Choose a fitting model.** Claude Haiku 5.5 (`claude-haiku-5-5`) is rated Fastest in comparative latency, ahead of Claude Sonnet 5.6 (Fast), Claude Opus 5.6 and Claude Fable 5.2 (both Moderate).
- **Choose an effort level.** The `effort` parameter steers how deeply Claude Haiku 5.5 thinks, and defaults to `medium` on the Claude API.
- **Shape the prompts.** Actual latency depends on prompt length and output length as well as thinking effort.
- **Stream the output.** Streaming delivers text as it is produced.

He can try Claude Haiku 5.5, test effort levels, trim the prompt and stream replies. The Reduce latency guide covers these techniques.